**Replacing a code check that blocks bulk jobs**

A homework-help app has an `if` statement that stops its tutoring service from submitting bulk jobs to Claude Platform on AWS. The developer would prefer a rule that a refactor can't remove. IAM can enforce it. This policy, for a principal using SigV4 authentication, allows real-time inference and denies batch processing:

```json
{
  "Version": "2012-10-17",
  "Statement": [
    {
      "Effect": "Allow",
      "Action": [
        "aws-external-anthropic:CreateInference",
        "aws-external-anthropic:CountTokens",
        "aws-external-anthropic:GetModel",
        "aws-external-anthropic:ListModels",
        "aws-external-anthropic:GetWorkspace"
      ],
      "Resource": "arn:aws:aws-external-anthropic:*:*:workspace/*"
    },
    {
      "Effect": "Allow",
      "Action": ["aws-external-anthropic:ListWorkspaces", "sts:TagGetWebIdentityToken"],
      "Resource": "*"
    },
    {
      "Effect": "Allow",
      "Action": "sts:GetWebIdentityToken",
      "Resource": "*",
      "Condition": {
        "ForAnyValue:StringEquals": {
          "sts:IdentityTokenAudience": [
            "https://api.anthropic.com",
            "https://platform.claude.com"
          ]
        },
        "StringEquals": {
          "aws:CalledViaLast": "aws-external-anthropic.amazonaws.com"
        }
      }
    },
    {
      "Effect": "Deny",
      "Action": [
        "aws-external-anthropic:CreateBatchInference",
        "aws-external-anthropic:GetBatchInference",
        "aws-external-anthropic:ListBatchInferences"
      ],
      "Resource": "*"
    }
  ]
}
```

The two STS actions are required of every caller. `ListWorkspaces` sits under `"*"` because it is account-scoped. A principal that uses an API key also needs `aws-external-anthropic:CallWithBearerToken` in the statement that holds `ListWorkspaces`.